A museum's audio-guide app is making its first call to Claude Opus 5.6 in Microsoft Foundry, and the reply is `Deployment not found`. The developer copied the model's ID into the request and assumed that was enough.

For `Model not found` or `Deployment not found`, there are three checks. First, the model must have been deployed. Second, `model` (`Model` in the C# and Go SDKs) must hold the deployment name. That name defaults to the model ID, such as `claude-opus-5-6`, but a custom name replaces it. Third, the model or deployment must be available in the developer's Azure region.

This Python call, using an existing `AnthropicFoundry` client, assumes the default name was kept:

```python
message = client.messages.create(
    model="claude-opus-5-6",  # deployment name
    max_tokens=1024,
    messages=[{"role": "user", "content": "Hello!"}],
)
```